A retail chain's administrator, Priya, has finished entering new desktop Claude settings on claude.ai, yet the store managers' laptops keep running on the full configuration that IT pushed through device management last year.

That is how Claude Desktop on third-party (3P) treats an MDM profile containing any key other than app-behavior keys. The device uses the profile's configuration until its user moves the device to the Enterprise Admin Console's configuration by signing in. The move requires Claude Desktop 2.37337.0 or later. Priya should bring the laptops to that version and then ask each manager to sign in with a work account. She should also confirm that the profile has no key that restricts the deployment mode, because such a key makes the app ignore the console.